At the start of an interactive Claude Code session, a line like this may appear:

```text
This session names claude.ai Project 4b1d7e2a-9c3f-4e8a-b6d1-2f5a7c9e0b13 for usage reports (~/.claude/settings.json)
```

It reports which claude.ai Project the session names and, in parentheses, the file where the value was found. A UUID in it should be compared with the address of a Project that the user is able to open. No `claude -p` or SDK run displays it. The line results from setting the `attributionProject` key.